# The drill step in `cold-call-prep`

A cold-call is the moment in a law school class when the professor questions a student on the assigned case. The `cold-call-prep` skill, part of the Law Student plugin in Anthropic's claude-for-legal repository, rehearses that moment. After predicting 6-10 likely questions, the skill reaches Step 3, the drill, where it tells Claude to use the `socratic-drill` pattern: put one question to the student, wait for the answer, and let the quality of that answer decide the next move.

An answer that is both right and well-reasoned earns an acknowledgment, and the drill advances to the next question. A correct conclusion with sloppy support does not pass. The skill tells Claude not to let it slide and supplies a model prompt: "You got there, but explain — why does the court's reasoning support that?"

Wrong answers are handled without handing over the correct one. Claude is instructed to ask a narrowing question, meaning a smaller question that points toward the material the student overlooked, and to walk the student to the answer. The skill's example is "What facts does the court rely on?" If the student is stuck, the instruction is to narrow further, for instance: "Before we go to the holding — what's the procedural posture?"

The last branch covers a student who is genuinely lost. Here the skill tells Claude to send the student back to the case itself, with the words: "This is a re-read, not a guess-your-way-through. Come back when you've read it again."